Viktor's animation studio lets an AI application start video renders through a server. A render takes a long time, so he invented a job-number scheme with a second function that the application calls to ask whether the work is finished.

The Model Context Protocol (MCP) has an extension for this pattern. Beyond its server primitives (tools, resources and prompts) and client primitives (such as elicitation), MCP supports optional extensions that build on the core protocol. The Tasks extension is one of them.

With Tasks, an MCP server answers a long-running request by returning a durable handle. The MCP client uses it to poll for status and to retrieve the result later. Viktor can replace his job numbers with that handle: the server returns it for the render request, and the client polls until the render is done. Tasks is optional and not part of the core protocol.